**Troubleshooting: Name and Type Mistakes When Streaming with the Claude API C# SDK**

Streamed replies in the Claude API C# SDK arrive as `RawMessageStreamEvent` objects, and an aggregator is the helper that collects those events into a final `Message`. The entries below cover mistakes in method names, imports and helper types.

**`TryPickMessageStop` is not found.** That method does not exist on `RawMessageStreamEvent`. Replace it with `TryPickStop`. The picker methods are named without the `Message` or `Raw` prefix, which gives the three short names `TryPickStart`, `TryPickDelta` and `TryPickStop`. The remaining three concern content blocks: `TryPickContentBlockStart`, `TryPickContentBlockDelta` and `TryPickContentBlockStop`. A picker name with `Message` in it is a sign that the prefix was kept by mistake.

**A streaming type is not resolved.** Compare the file's imports with the three namespaces used when streaming with `MessageContentAggregator`:

```csharp
using Anthropic;
using Anthropic.Helpers;
using Anthropic.Models.Messages;
```

**The code moved to the beta client and still uses the old aggregator.** `MessageContentAggregator` goes with streams from `client.Messages`. A stream obtained through `client.Beta.Messages` is collected with `BetaMessageContentAggregator`, so the helper type has to change along with the client property.

**The loop exists only to wait for the end.** When no event is actually handled and the goal is the completed reply, both the loop and the aggregator can be dropped. One call on the stream, given a `MessageCreateParams` named `parameters`, returns the final message:

```csharp
Message message = await client.Messages.CreateStreaming(parameters).Aggregate();
```